Recorded fixtures drive the tests for a municipal permit intake assistant. Its developer needs a realistic fake of what the event stream shows when the agent asks a second model for guidance, and wants to know whether a test may assert the exact sequence.

In Claude Managed Agents (beta), that second model is the advisor, and each consultation runs in a platform-spawned thread named `anthropic.advisor`. The typical sequence has five events:

1. `session.thread_created`
2. `session.thread_status_running`
3. `agent.thread_message_received`, carrying the advice
4. `session.thread_status_idle`, with `stop_reason: end_turn`
5. `session.thread_status_terminated`

This list makes a good first fixture, but it is only the typical order. The advice is not guaranteed to precede the idle and terminated events. A strict sequence assertion would be wrong, and the test suite should include further fixtures in which the advice comes after the idle event or after the terminated event.